A startup check for a food-truck ordering assistant should confirm that the runtime setup named in its config can be fetched. The developer has the ID, guesses at a method name, and gets a compile error. The stopgap is to fetch a list of setups and scan for a match.

In Claude Managed Agents that setup is an environment, with an ID that starts with `env_`. The Anthropic Go SDK names the single-item lookup `Get`, found on `client.Beta.Environments`. It takes a context, the ID and an empty params struct. `List` is the separate call for listing environments and takes no ID.

```go
env, err := client.Beta.Environments.Get(ctx, environment.ID, anthropic.BetaEnvironmentGetParams{})
if err != nil {
    panic(err)
}

environments, err := client.Beta.Environments.List(ctx, anthropic.BetaEnvironmentListParams{})
if err != nil {
    panic(err)
}
```

The startup check needs only the first call.